"Print the CA fingerprint" is the step that gathers evidence when you audit the certificate authorities (CAs) of a Claude Enterprise MCP tunnel. Do it for each install, counting stopped ones and any that share a cluster or host. On Helm, use the install's own name and cluster context. On Docker Compose, work from the install's own deployment directory. An added host uses the CA of its first host. When an Owner compares the results with **Certificates** on the tunnel's page, a forward proxy's CA isn't expected there.